Early feedback and hands-on testing are the reasons that some Claude API functionality is offered before general release. These pre-release capabilities are called beta features. In TypeScript or JavaScript code built on `@anthropic-ai/sdk`, the majority of them are reached by inserting one property between the client and the resource: a message request that uses a beta goes to `client.beta.messages.create()`. Most betas follow this pattern, but the coverage is not total. The property to look for on the client is named `beta`.